**Q: I'd love to base our internal Claude course on Anthropic's research, but there's no budget. Is there anything I can use, and how do I hear about new findings?**

Anthropic's AI Fluency framework and courseware are freely available, and organizations building Claude training can use them to ground their programs in the research. To be notified about new research on AI fluency, sign up for the AI Fluency newsletter. The AI Fluency Index, Anthropic's study of how people get better at working with Claude in Chat, Claude Code and Claude Cowork, tracks these patterns monthly, and Anthropic plans to keep publishing what it learns as the products evolve and the dataset grows.